When the goal is a financial model in Excel that spans multiple tabs, the Daloopa plugin for Claude has a skill for that task, called `build-model`. Daloopa's marketplace listing mentions Excel for two of its six skills. The other one, `comp-sheet`, produces an industry comp sheet, while the multi-tab financial model is the work assigned to `build-model`.